Lars runs the platform team's internal services, including a bootstrap endpoint he stood up when configuring the Office add-in's telemetry. Now he is asked to tie traced add-in sessions to employees, and he is considering making people log their usage in a shared spreadsheet.

He already has a usable record. His company runs Office agents in a direct provider deployment (Amazon Bedrock, Google Vertex AI, or a gateway), where the spans (trace records) sent to the custom OpenTelemetry collector lack `user.email` and `user.account_uuid`. The bootstrap endpoint, however, receives the user's Entra ID token as a Bearer header. That makes the endpoint's request log one of the places to attribute a session to a user.

Lars filters spans by `session.id`, notes the file in `document.url`, and correlates that session against the bootstrap request log. Entra sign-in events and gateway access logs are the alternatives.